**I believe a random sample of everyday traffic is the fairest test of Claude effort levels. Hand-picking a nasty case seems like bias. Wrong?**

Leaving it out is the bigger distortion. Cost-quality curves on the Claude API are flattest on easy tasks, so a sample made only of routine requests tends to show little difference between effort levels. Higher effort earns its cost in the hard tail, the minority of difficult tasks. Add at least one case you already know is hard, so the sweep has a chance to reveal what a lower `output_config.effort` gives up. The hard case may pass at low effort anyway: difficult work doesn't automatically need a high setting, and only the sweep tells you whether more effort still buys accuracy on your workload.